**Q: A teammate told me the code-standards skill in the plugin-dev example is purely about style and says nothing on security. True?**

Your teammate is mistaken. The `code-standards` skill of the sample `code-quality` plugin, in the plugin-dev plugin of anthropics/claude-plugins-official, has a "Security Practices" part in its `SKILL.md` with five items. Code should validate all external input and sanitize data before output. It should use parameterized queries. It should never log sensitive information, and its dependencies should be kept updated.

Security practices are also one of the five areas that the skill's overview says it standardizes, alongside code style and formatting, naming conventions, documentation requirements and error handling patterns.